**Q: So the point of the risk skill in the Bio-Research plugin is to get my project down to zero risk before I start, right?**

No. The Risk Assessment and Assumption Analysis skill in Anthropic's Bio-Research plugin says outright that eliminating risk is not the goal, and its reason is that risk-free projects tend to be incremental. Its core principle is "Don't avoid risk; befriend it." In practice the skill asks for three things: name each risk, quantify it, and then work steadily to chip away at it. A project that has been through the skill can still carry real risk, but that risk has been identified and measured and is being reduced over time.